`workspaceVmIpv6Enabled` is the Claude Desktop on 3P (third-party) managed-configuration key that the app displays as "Enable IPv6 in the workspace VM". It is in the Connection category and also works with the Admin Console. The key has had two names: before version 19.28495.0 it was called `coworkVmIpv6Enabled`, and `workspaceVmIpv6Enabled` is the name that replaced it.